**`submitted_by_user_id` and `reviewed_by_user_id`**

`submitted_by_user_id` and `reviewed_by_user_id` are optional, nullable strings on `org_library_submission_resolved`, the Compliance API activity (`GET /v1/compliance/activities`) that records decisions on skill and plugin submissions to the organization library. The first is the member who made the submission, and the second is the library reviewer who made the decision. `reviewed_by_user_id` is unset when the submission was accepted without review (`publish_policy` "open"), or when the reviewer's account had been deleted by the time the record was written.